**Q: I'm new to consulting and curious what kind of model building Crunched can take on. Any concrete examples?**

Crunched, an AI Excel analyst built on Claude, fills out templates, links into input sheets, and builds valuation models, business cases and analyses from scratch. Anthropic's case study on the company gives two examples. A private equity associate who receives a counterpart's model can have Crunched link its "management scenario" into the associate's own LBO (leveraged buyout) model. A consultant sizing the total addressable market for online beauty products in Florida can get a fully linked market model with granular assumptions, verifiable rationales and clickable links. One management consulting firm used Crunched to build fully linked market sizing models in hours instead of days.